**Slow answer equals wrong answer?**

*In my Claude app's eval I set `grade` to 0 whenever a case exceeds my time limit. Too slow is as bad as wrong, right?*

Don't write a zero for it. When a case hits the per-case wall-clock ceiling (the hard limit on total time for one case), the runner should fail it and record it as a timeout. Timeout is its own failure class, separate from refusals, harness or serving errors and genuine failures. A zero would hide that cause, since zeros all look alike in the score column, and the real culprit may be a hung connection. Put the attempt in the `errors.jsonl` sidecar with its failure class. Keeping it out of `results.jsonl` also lets resume run the case again.